To avoid asking Zoom for a new token on each API call, an app using the S2S OAuth flow can keep the access token in Redis and let the cached entry lapse 10 seconds before the token itself does. The lifetime comes from the `expires_in` value in Zoom's token response, so the recommended call is `redis.setex('zoom_token', expires_in - 10, access_token)`. The partner-built Zoom plugin's OAuth token lifecycle guide gives this recommendation under the heading "Cache S2S Tokens".